**Decision guide: choosing how to build a Claude commerce agent**

The repository for Anthropic's commerce agent blueprint includes reference implementations for building each of its agents, consumer and merchant, on Claude's frameworks. There are three frameworks to choose from.

- **Choose the Messages API if you want full control over your agent loop.** It gives direct access to the model.
- **Choose the Claude Agent SDK if your team wants to build the harness itself.** It offers the same agent loop and tools that power Claude Code, in Python or TypeScript.
- **Choose Claude Managed Agents if you do not want to manage infrastructure.** It is a composable suite of APIs for building production agents.

Once you have picked a reference implementation, the blueprint's Claude Code plugin is the tool for starting work. It is available in the repository, and it takes the blueprint together with your chosen implementation so that you can begin building in Claude Code.

Scope is a separate decision. You do not have to adopt every skill: start with the ones that match your surface and leave the rest. The setup flow walks through where the agents run, which systems they connect to, and which workflows you want to change.

One condition holds whichever framework you select. The blueprint is an open reference implementation, not a supported product. You fork the repository and own what you build from it. Anthropic doesn't maintain it or accept contributions, and the reference code itself carries no service level agreement.